**Quick one: if I mutate the Claude tool runner's messages mid-iteration, does it merge my edits with its own?**

There is no merge. In the beta tool runner of Claude's SDKs, your loop body executes after a Messages API response arrives and before the following request goes out. In that window you can read the response message and alter the runner's state.

Once the body returns, the runner looks at whether the message history was modified. If it was, the automatic append of the assistant message and tool results is skipped, and your state is used unchanged. If it wasn't, the runner appends them and continues when the message has tool calls, and exits when it has none.